While planning tests for a calendar assistant built with the Claude API, a QA engineer named Hana wants to know which calls to expect for each question. The assistant is an agent, so Claude is given tools and picks the sequence itself. Its tools are `get_current_datetime` (current date and time), `add_duration_to_datetime` (adds time to a given date) and `set_reminder` (creates a reminder for a specific time).

The chain depends on the request. For "What's the time?", Claude calls `get_current_datetime` alone. For "What day of the week is it in 11 days?", Claude calls `get_current_datetime` and then `add_duration_to_datetime`. To set a gym reminder for next Wednesday, Claude might use all three in sequence, including `set_reminder`.

Hana should treat that last chain as a possibility rather than a guarantee, since an agent has no rigid sequence defined for it.